Claude Platform on AWS differs from the Claude API in preserved thinking by exactly two models: it omits Claude Mythos 5.2 and Claude Mythos 5.1. The feature, which determines whether a model can use thinking blocks returned from earlier turns, is listed there for Claude Fable 5.2 and 5.1, Claude Opus 5.6 and 5.5, Claude Sonnet 5.6 and 5.5, and Claude Haiku 5.5, in both the Messages API and Managed Agents.